The Stop button in a newsroom's research app was meant to pause only the lead agent. An editor clicks it, and all four helper agents gathering sources halt too.

The app runs a Claude Managed Agents (beta) multiagent session, in which a coordinator on the primary thread delegates to subagents on their own threads. Its button sends this through the Python SDK:

```python
client.beta.sessions.events.send(
    session.id,
    events=[{"type": "user.interrupt"}],
)
```

With no `session_thread_id`, a `user.interrupt` reaches every thread in the session that is not archived, the primary included. It is a session-wide stop and should be labeled that way in the interface. Targeting one thread requires passing `session_thread_id`. When dynamic workflows are on, open workflow runs and their threads have their own interrupt rules, and an interrupt naming the primary thread acts on them in the same way.